**Q: Which SDK call actually sends something to Claude?**

The call is `messages.create`. With the Claude SDK, your code uses it to send an API request to Claude, and it gets back a structured response to read. You need a Claude Console account, an API key from platform.claude.com and credit on the account before making that first request. For a guided walkthrough, the Claude Academy course Claude Platform 101 covers sending a first request with `messages.create` and reading the response. Its lesson "Your first API call" uses the TypeScript SDK, `@anthropic-ai/sdk`, with Node and npm.